When Claude Code is in the middle of answering and you realize your request was missing a detail, you do not have to let the response run to the end. You can stop Claude mid-response and get back to typing with one tap of the Esc key. Tap it only once for this purpose, since pressing Esc twice brings up the rewind/checkpoint menu. The `?` key shows the shortcuts for your own terminal or IDE, which may differ slightly.